Two details can trip up a Team or Enterprise admin who wants Always allow on one of the 11 Microsoft 365 tools that Claude limits to per-use confirmation by default. A setting saved earlier than November 9, 2026 needs a fresh save, and an organization running several Microsoft 365 connectors needs to repeat the save on every connector. Admins who see a notice about these write tools can make the change on the Tools tab, in Review tool restrictions, or in Review write tools.